The contract on a junior lawyer's desk does state a ceiling on what each side can owe, and he is tempted to tick the box and move on. His supervisor asks whether the ceiling actually protects anyone.

The /review-contract skill in the legal plugin of Anthropic's knowledge-work-plugins repository names four common limitation of liability problems. The cap may be set at a fraction of fees paid, such as "fees paid in the prior 3 months" on a low-value contract. Carveouts, the liabilities left outside the cap, may be asymmetric and favor the drafter. They may also be so broad that they effectively eliminate the cap, as with "any breach of Section X" where Section X covers most obligations. Finally, one party's breaches may have no consequential damages exclusion. The skill does not give legal advice, so a licensed attorney should confirm any finding.